**How `max_tokens` is shared between thinking and text**

`max_tokens` covers thinking tokens as well as text on Claude Fable 5.2. With a small value, a Messages API response can stop with `stop_reason: "max_tokens"` after a `thinking` block and before any text appears. Requests that fit a tight limit on Claude Fable 5.1 thanks to a prompt line discouraging thinking are exposed at `medium` effort and above, where that line doesn't keep Claude Fable 5.2 from thinking. Either raise `max_tokens` or pick a lower effort level.